**MyChatBot and Its Connector for Claude**

MyChatBot is a product listed in the Claude marketplace under the description "Build and run an AI sales agent for your business". Two parts are involved, and they serve different people.

The first part is the sales agent, which faces customers. It talks to them in four places: the business's own website, Telegram, WhatsApp and Instagram. MyChatBot's listing says that the agent answers questions, recommends products, captures leads and takes orders, and that it does so around the clock.

The second part is the connector, the piece that a business adds to Claude and that faces the person running the business. Through the connector, that person builds the sales agent and operates it from a Claude chat. Requests are written in plain English, and there is no need to open a dashboard.

A MyChatBot account is required. Connecting from Claude signs the user in, and the same step can create an account on the spot. No API keys are needed.

Once the agent is at work, the Claude chat is also where the owner follows the results. The listing describes four kinds of daily check. Asking how the shop did this week returns orders, revenue and the channels that they came from. The owner can also read any customer conversation, look at the newest leads, and check what the agent has learned.